For the detailed, report-by-report checklist of what to analyze in a TRES Finance XLSX export, the file to read is `references/analysis-playbook.md`. It covers each report type, going beyond the general pattern of checks that SKILL.md groups by report family. The playbook is a reference file of tres-report-analyzer, the skill in the TRES Finance plugin for Claude Code that summarizes findings from these exports.